A contracts manager submits an agreement containing a residuals clause, something her team has never written a position on, and she wants the answer to hold the next time the clause appears.

The nda-review skill in Anthropic's `commercial-legal` plugin covers this gap. If the playbook has no `NDA triage positions` section, or is silent on a term such as residuals clauses, survival period, or one-way NDAs where the company is the receiver, Claude is told to ask the user for a default position: "when should this be GREEN, when YELLOW, when RED?"

Claude then records her answer in `~/.claude/plugins/config/claude-for-legal/commercial-legal/CLAUDE.md` so the next review is consistent, and proceeds with the triage using the new position.